**Q: Wouldn't it be simpler if the host just put a global object into my MCP App's page and I called methods on it? Why wasn't that the standard?**

SEP-1865, the MCP Apps proposal created on 2025-11-21 and now Final, considered a global API object for communication between UI and host and rejected it. It had two problems: the object needs injection that is specific to each host, and it fails with external iframe sources. The accepted design uses the Model Context Protocol's JSON-RPC for that channel instead. A friendlier calling style isn't ruled out, because the SEP allows that syntactic sugar may still be added on the server or UI side. Later protocol changes appear in the current specification, not in the SEP.